**Q: Minimum config for an OpenTelemetry destination in Anthropic's Terraform provider?**

A: The `anthropic_telemetry_destination` resource needs two arguments: `endpoint_url`, the base URL of your collector's OTLP/HTTP endpoint, and `workspaces`, which says which of the organization's workspaces it covers. The documented example sets only those two, with a placeholder URL:

```terraform
resource "anthropic_telemetry_destination" "example_telemetry_destination" {
  endpoint_url = "https://gateway.example.com"
  workspaces   = { all = {} }
}
```

Four more arguments are optional. `display_name` is a human-readable name of 1 to 255 characters. `headers_wo` holds the request headers sent with each delivery, and `headers_wo_version` is the companion number you change whenever those headers change. `traces` holds the settings for the traces that the destination receives.